Upgrading a Bedrock application from Claude Sonnet 5.5 to Claude Sonnet 5.6 raises a platform question if the application compacts conversations and sends thinking blocks back. Amazon Bedrock does not list Sonnet 5.6 for the compaction and preserved thinking beta, and the same is true of Claude Opus 5.6 and Claude Fable 5.2. The team can stay on AWS by switching routes: all three models are listed for this Messages API beta on Claude Platform on AWS.